A verified organization might run one service on Microsoft Foundry, a second on Google Cloud and a third directly against Anthropic's Claude API. All three can name the model in the same way. Whether the Google Cloud offering is Claude Models on Google Cloud (Google managed) or Claude Models on Google Cloud (Anthropic managed), the identifier is `claude-mythos-5-2`, which selects Claude Mythos 5.2, the verification-only version of Claude Fable 5.2.